**Boto3 question: which `service_name` do I use to list Claude models on Amazon Bedrock, and where are the IDs in the response?**

Create the client with `service_name="bedrock"`, then call `list_foundation_models` with the provider filter `byProvider="anthropic"`. The response contains a list under `modelSummaries`, and every entry in it has a `modelId`:

```python
import boto3

bedrock = boto3.client(service_name="bedrock")
response = bedrock.list_foundation_models(byProvider="anthropic")

for summary in response["modelSummaries"]:
    print(summary["modelId"])
```

Each printed value is a base model ID, with no routing prefix such as `global` or `us`. To call a model you pass an inference profile ID, which puts a prefix and a period before the base ID. Most AWS regions answer an unprefixed base ID with an HTTP 400 error.